A property-listing site writes home descriptions with Claude and runs that workload on Claude Platform on AWS. The team lead wants a weekly summary of tokens and spending, and a developer has drafted a job from a snippet that requests `/v1/organizations/usage_report/messages` and `/v1/organizations/cost_report`.

Those paths belong to the Usage and Cost API, a legacy API for historical usage and cost reports that is supported for Claude Console organizations. On Claude Platform on AWS, developers should use the Usage and Cost Analytics API instead of the Usage and Cost API.

The developer should therefore build the weekly job on the Usage and Cost Analytics API. It is in beta, and it reports both usage and cost, with more grouping and filtering dimensions than the legacy API. Anthropic also recommends it for new integrations in general.